About 25k tokens of context, down from about 200k+, is what one built-in Claude Code skill cost to load after version 2.1.234 shipped on August 17, 2026. Loading the reference documentation only on demand was the method behind the reduction. The skill that received this change was `claude-api`.